**I'm new to administering Claude Code. Am I right that with the Claude apps gateway, I'd add and remove developers just through our identity provider?**

That's right. An identity provider is the system that holds an organization's user accounts and handles corporate single sign-on (SSO). With the Claude apps gateway, onboarding a developer means adding that person to the identity provider, and offboarding means removing them from it. The gateway, a self-hosted control plane for Claude Code on Amazon Bedrock, Google Cloud, or Microsoft Foundry, replaces the practice of issuing a cloud credential to every developer and pushing settings to every laptop.